**Project diary: two weeks of a museum inventory in one container (Python SDK)**

**Day 1.** We began with the Claude API's code execution tool and `claude-opus-5-6`. Our material was an XML export of the collection, WebP photos of the objects and a `.md` file of curator notes. These match the three upload categories: data (CSV, `.xlsx` or `.xls`, JSON, XML), images (JPEG, PNG, GIF, WebP) and text (`.txt`, `.md`, `.py`, `.js` and similar). We stored the container ID from the response.

```python
tools = [{"type": "code_execution_20260120", "name": "code_execution"}]
response = client.messages.create(
    model="claude-opus-5-6", max_tokens=16000, messages=messages, tools=tools
)
container_id = response.container.id
```

**Day 2.** A findings file was created in the container through `text_editor_code_execution`. We never declared that name. It comes automatically with `code_execution` and can create, view and edit files.

**Day 9.** The curator asked for corrections. Containers persist for 30 days and can serve more than one request, so we passed the stored ID and the findings file was still there to edit.

```python
response = client.messages.create(
    model="claude-opus-5-6", max_tokens=16000, messages=messages,
    tools=tools, container=container_id,
)
```

A later response may have no `container`, so we keep the last ID received. Without the ID, work runs in a new container that lacks the earlier files.

**Day 14.** We checked the cost. These requests used neither web search nor web fetch, the pairing that makes code execution free. They therefore fall under the 1,550 free hours that our organization gets each month, and any hour past that allowance would be billed at $0.05.